Mid-conversation system messages in the Claude API carry operator instructions that turn up once a conversation is already under way. Each one is an entry of the form `{"role": "system", "content": "..."}` in `messages[]`. Three typical uses are a mode switch, updated context, and dynamically injected state. A mode switch can look like this:

```json
{"role": "system", "content": "Terse mode enabled - keep responses under 40 words."}
```

The content is text-only. The message works only where both the model and the platform support it, which excludes Claude Sonnet 5.